**Q: Must I write `"allowed_callers": ["direct"]` on a Claude API tool before the model can use it? An old template of ours insists on it.**

It isn't required. `allowed_callers` is an optional property that restricts which callers can call a tool, and `"direct"` is the default when you omit it. `"direct"` means that the model calls the tool itself by producing a `tool_use` block, so leaving the line out gives the same result as writing it.

You need the property when you want something else, such as letting code in a code execution sandbox call the tool with `"code_execution_20260120"`.

A template that adds it everywhere can cause trouble: `allowed_callers` isn't available on `mcp_toolset`, and the wait tool (`wait_20261101`) returns a 400 error for it.